The `matter-workspace` skill is part of the commercial-legal plugin, also called the Commercial Counsel plugin, in Anthropic's claude-for-legal GitHub repository. It manages matter workspaces. A matter workspace holds the context for one client or engagement and keeps it separate from every other. The skill describes itself as a "thin file-management layer" and is aimed at multi-client practitioners in private practice, whether solo, small firm or large firm, whose context from one matter must not leak into another.